The compaction trigger on the Messages API, the token count at which a conversation is summarized, is not a hard ceiling on prompt size. In Anthropic's test on Claude Haiku 5.5, each user turn added 10,000 tokens. The summary was written from the triggering prompt plus 44 tokens, and together these ran up to 7,269 tokens over the trigger. With the trigger at 90,000 tokens, the largest prompt held 97,269 tokens, which is still under 100,000.